If a user-deletion or write request heads to Amplitude from Claude Tag after the API key credential has been restricted to `GET`, it fails to authenticate because no keys are attached to it. Only `GET` calls under the `/api/` path match the credential and carry the Amplitude key pair. The keys are added as requests cross the network boundary, outside the sandbox, and the component that does this matching and injection is the Agent Proxy.